Setting `time_bucket_width` on a request to Claude Platform's Usage and Cost Analytics API gives each period its own row. In a report by project and project tag (beta, header `analytics-usage-cost-2026-08-24`), one project can then be listed several times with an identical ID and an identical tag value. Grouping by another dimension has the same effect, with one row for each combination. Such repeats are expected. The parameter is spelled `timeBucketWidth` in the Java and PHP SDKs and `TimeBucketWidth` in the C# and Go SDKs.